Before starting a newly upgraded stack, anyone who runs self-hosted Claude Managed Agents on Docker Compose with a custom certificate authority has two chores. This applies to each upgrade, not only the first one. The mount to `/etc/cma-server/ca.pem` has to be set up again in `docker-compose.yml`, including in the `volumes:` list of the `cma-server` service when that list exists. The certificate file itself, `ca.pem`, must be copied over as well.